**Porting an agent from TypeScript to Python. Do I have to copy all of `os.environ` into `env` to keep my LLM gateway variables, like spreading `process.env`?**

That step is unnecessary in the Python Agent SDK. `ClaudeAgentOptions(env=...)` merges on top of the environment that the spawned Claude Code process inherits, so gateway variables set in the parent process carry through with no spreading. To set the gateway address and token in code, pass just those two:

```python
options = ClaudeAgentOptions(
    env={
        "ANTHROPIC_BASE_URL": "https://llm-gateway.example.com",
        "ANTHROPIC_AUTH_TOKEN": os.environ["GATEWAY_KEY"],
    }
)
```

Your habit comes from the TypeScript Agent SDK, where setting `options.env` replaces the environment entirely and `process.env` has to be spread in.